**Q: I own our lab's Claude Team account and want to roll out the Scientific Problem Selection skill. Is there a setting I should check before uploading anything?**

Check two switches first. As an Organization Owner on a Team or Enterprise plan in Claude.ai, open Organization settings, search for "Skills", and click the first result. On that page, make sure the switch for skills and the switch for code execution are both turned on. Having only one of them on is not enough, so confirm each. With both switches on, you can go on to your organization's skills and plugins and upload the ZIP file for the scientific-problem-selection skill through the add button at the top.